`agent_toolset_20260401` is the built-in toolset type in Claude Managed Agents (beta). In an example GitHub agent on model `claude-opus-5-6`, it appears beside the GitHub `mcp_toolset`. Its `default_config` enables the toolset by default with a `permission_policy` of type `auto`, and its `configs` entries turn off `web_fetch` and `web_search`. The TypeScript `tools` array for `client.beta.agents.create` reads:

```ts
tools: [
  {
    type: 'agent_toolset_20260401',
    default_config: { enabled: true, permission_policy: { type: 'auto' } },
    configs: [
      { name: 'web_fetch', enabled: false },
      { name: 'web_search', enabled: false },
    ],
  },
  { type: 'mcp_toolset', mcp_server_name: 'github' },
],
```